Amara has tracked down a bug in how the Bedrock package of the Anthropic SDK for TypeScript works out which credentials to use. Before closing the ticket, she asks herself whether the same flaw could exist anywhere else in the repository.

It could. The CLAUDE.md file of `anthropic-sdk-typescript` notes that the platform clients each resolve credentials and translate requests, so they are copies of one another. The file describes the SDK's stable and beta code the same way, as parallel copies, and there it tells contributors who change one to check whether its twin needs the same change.

The platform clients live in `packages/{aws,bedrock,foundry,google-cloud,vertex}-sdk` and are released as separate packages. Amara reads the credential and translation logic in the other four. Each package has its own `CHANGELOG.md`, so a pull request adds its line to the changelog of the package it changes.